**Q: A colleague mentioned that Anthropic shows a sample skill for company communications. What kinds of writing does it cover?**

The sample is named internal-comms, and it appears on Anthropic's Agent Skills page as an example SKILL.md, the Markdown instruction file inside a skill's folder. Its purpose is to help write internal communications in the formats a company likes to use. Under "When to use this skill" it lists seven types: 3P updates, company newsletters, FAQ responses, status reports, leadership updates, project updates and incident reports. The "3P" in the first item stands for Progress, Plans, Problems. The skill's description says Claude should use it whenever asked to write some sort of internal communications.